An engineer at a game studio builds his agent's configuration and sandbox rules in code. His launcher logs each process's command line, and the long configuration clutters those logs, so he would like it to travel another way.

In the TypeScript Agent SDK, the `sandbox` option takes a `SandboxSettings` value and configures sandbox behavior programmatically. The `settingsDelivery` option decides how the inline `settings` and `sandbox` options reach Claude Code. With the default, `'argv'`, they are passed as a command-line argument. With `'initialize'`, they are sent over stdin, which is what he wants.

```typescript
options: {
  sandbox: mySandboxSettings,
  settings: myInlineSettings,
  settingsDelivery: "initialize",
}
```

Two version floors apply. `settingsDelivery` requires Agent SDK v0.3.345 or later, and the `'initialize'` value also requires Claude Code v2.1.327 or later.